A school district's web technician wants cafeteria menus, a link to the bus schedule page and a welcome video pushed to the screens in staff rooms, with stale items swapped out weekly. The permission he is looking for appears in the granular OAuth scopes reference of the Zoom plugin for Claude (anthropics/knowledge-work-plugins), under Zoom Rooms Content:

```
zoom_rooms:write:digital_signage_library_contents:admin
```

A `:master` version is listed as well. According to the reference, this scope goes with adding a digital signage URL, adding a digital signage image or video, updating a Digital Signage image or video file, updating a content item's attributes and deleting a content item. The schedule link is the URL call, the menu and video are the image-or-video call, and replacing or removing old material uses the same `write` scope.